A person can pay a seller for what are described as Anthropic shares and still end up with no stockholder rights at all. This happens when the purported sale is invalid, in which case Anthropic does not treat the buyer as one of its stockholders. A deal has that outcome whenever it lacks proper approval from Anthropic's Board of Directors, which the company's bylaws require for any sale or transfer of its stock.